# How to Start a Claude Managed Agents Session That Uses a Repository's Skills (Python)

These steps use the Python SDK (`anthropic>=2.0.0`) and the Claude Managed Agents beta. They mount a GitHub repository so that the skills in its root `.claude/skills/` directory reach the agent at session start.

**1. Provide a GitHub token.** The repository resource takes it in `authorization_token`. Because `anthropics/claude-cookbooks` is public, a fine-grained personal access token with public-repo read access is enough.

```python
import os
import anthropic

BETAS = ["managed-agents-2026-04-01"]
GH_TOKEN = os.environ.get("GITHUB_TOKEN")
client = anthropic.Anthropic()
```

**2. Create an Anthropic-hosted environment.** The type must be `anthropic_cloud`, since self-hosted sandboxes do not clone GitHub repositories and therefore discover no repository skills.

```python
env = client.beta.environments.create(
    name="repo-skills-demo",
    config={"type": "anthropic_cloud", "networking": {"type": "unrestricted"}},
    betas=BETAS,
)
```

**3. Create the agent.** It runs on `claude-sonnet-5-5` with the standard toolset and a general-purpose prompt. Nothing in the definition refers to skills.

```python
reviewer = client.beta.agents.create(
    name="cookbook_reviewer",
    model={"id": "claude-sonnet-5-5"},
    system="You review notebooks in the repository mounted under /workspace. "
    "When the repository provides a process for a task, follow it.",
    tools=[{"type": "agent_toolset_20260401"}],
    betas=BETAS,
)
```

**4. Create the session with the repository as a resource.** The session call joins the agent's ID, the environment's ID and a `resources` list holding one `github_repository` entry, here checked out at the `main` branch.

```python
session = client.beta.sessions.create(
    agent=reviewer.id,
    environment_id=env.id,
    title="Cookbook audit",
    resources=[
        {
            "type": "github_repository",
            "url": "https://github.com/anthropics/claude-cookbooks",
            "authorization_token": GH_TOKEN,
            "checkout": {"type": "branch", "name": "main"},
        }
    ],
    betas=BETAS,
)
print(session.id, session.status)
```

All three creation calls pass the same `betas` list.